The outgoing head of compliance at a services firm carries two things only in her head: which agency news deserves an alarm, and who is responsible for each policy. Her replacement starts next month.

If she runs `/regulatory-legal:cold-start-interview`, the setup skill of the regulatory-legal plugin in Anthropic's claude-for-legal repository, she can get both on paper. When a user did not upload materiality criteria, Claude offers at the end of that part to write the captured content up as a standalone materiality rubric, sorted into immediate vs. digest vs. FYI with her examples, so the team reads the same calibration. When a user did not upload a policy index, Claude offers a standalone policy-ownership index, formatted so a new GC or compliance hire "gets the landscape on day one." Both documents contain the same content the interview captured.